An order-tracking bot sends its system prompt to the Claude API steadily, about once a minute. Would paying for an hour-long prompt cache entry help? At that regular pace the shorter entry is continually refreshed with no added charge. The hour-long option is not quicker, since latency behavior matches across the two durations, with time-to-first-token generally improving for long documents. The bot should stay on the 5-minute cache.